**My claude-cookbooks PR fixes a bug and also bumps a dependency. I can tick more than one change type, right?**

Yes. The Type of Change section in the anthropics/claude-cookbooks pull request template tells contributors to check all that apply by replacing `[ ]` with `[x]`. It lists six options, and for your pull request they would be marked like this:

```markdown
- [ ] New cookbook
- [x] Bug fix (fixes an issue in existing cookbook)
- [ ] Documentation update
- [ ] Code quality improvement (refactoring, optimization)
- [x] Dependency update
- [ ] Other (please describe):
```

A bug fix here means a fix for an issue in an existing cookbook, and refactoring or optimization goes under code quality improvement. Anyone who checks "Other" is asked to describe the change.